An operations engineer gets a report that the company's app inside Zoom is down. From a terminal, he wants to learn whether the servers behind it respond at all.

The Zoom Apps SDK preflight runbook, in the partner-built Zoom plugin of the anthropics/knowledge-work-plugins repository, gives three copy/paste validation commands:

```bash
# 1) Verify app URL is reachable and returns HTML
curl -sS -i "$ZOOM_APP_URL"

# 2) Verify OAuth callback URL is reachable
curl -sS -i "$ZOOM_APP_CALLBACK_URL"

# 3) Verify backend token/config endpoint returns JSON
curl -sS -i "$ZOOM_APP_BASE_URL/api/config"
```

The first confirms that the app URL is reachable and serves HTML. The second confirms that the OAuth callback URL can be reached. The third confirms that the backend token/config endpoint answers with JSON. The expected result is HTTP 200/3xx with valid HTML or JSON, not generic 404/502 pages. If the engineer sees a generic 404 or 502, that URL has failed the check.